Scenario B2 in the `k12-lesson-differentiation` skill's social studies reference applies when a teacher links a lesson by URL. Claude is told to fetch the URL and read its content first. Should the fetch fail or return unusable content, it must surface the error clearly and ask the teacher to paste the text or upload the file: "Do NOT silently fabricate a lesson." Fetching completes Step 1 only, and Step 2, Ground in standards, still has to follow.